Deploying an app on Railway, changing its configuration, monitoring it and troubleshooting it when something breaks can all be done from inside Claude Code. The tool for this is a plugin that bundles Railway agent skills with a hosted MCP server, MCP being the Model Context Protocol. It appears on the Claude plugin marketplace under the name Railway.